Chess players photograph their paper scoresheets, and a club app wants each move's position as a fraction of the sheet. Its developer was about to log the shrunken size of every photo to do the conversion.

That bookkeeping is unnecessary. The Python helper `to_relative_coordinates`, reference code you keep in your project, takes a pixel coordinate returned by Claude and gives relative coordinates in [0, 1]. Pass `original_width` and `original_height` as the dimensions of the image you uploaded to the Claude API; it derives the resized ones itself through `resized_size`. The defaults of 1568 suit standard-resolution-tier models, and high-resolution-tier models need `max_edge=2576` and `max_tokens=4784`. It doesn't apply to PDF uploads, whose pixel dimensions you don't know.

```python
import math

def resized_size(width, height, max_edge=1568, max_tokens=1568):
    def fits(w, h):
        return (
            math.ceil(w / 28) * 28 <= max_edge
            and math.ceil(h / 28) * 28 <= max_edge
            and math.ceil(w / 28) * math.ceil(h / 28) <= max_tokens
        )

    if fits(width, height):
        return (width, height)
    if height > width:
        resized_h, resized_w = resized_size(height, width, max_edge, max_tokens)
        return (resized_w, resized_h)
    aspect_ratio = width / height
    lo, hi = 1, width
    while lo + 1 < hi:
        mid = (lo + hi) // 2
        if fits(mid, max(round(mid / aspect_ratio), 1)):
            lo = mid
        else:
            hi = mid
    return (lo, max(round(lo / aspect_ratio), 1))

def to_relative_coordinates(x, y, original_width, original_height,
                            max_edge=1568, max_tokens=1568):
    resized_w, resized_h = resized_size(
        original_width, original_height, max_edge, max_tokens
    )
    return (x / resized_w, y / resized_h)
```